To debug vanishing reasoning in an inventory assistant on Claude Fable 5.1, a developer switches on full HTTP logging. The files now contain every header, including his Claude API key.

Far less is required. He is investigating preserved thinking, the check on Claude Fable 5.1 that a `thinking` block's preceding conversation is unchanged. A capture for that purpose should hold two things: the request body and the `anthropic-beta` header. It should never include `x-api-key` or `Authorization`.

The replay probe, `drop_block_probe.py`, reads nothing else from a capture, and it warns when one carries a credential. For its own calls it authenticates against `/v1/messages` with `ANTHROPIC_API_KEY` or `ANTHROPIC_AUTH_TOKEN`. It is first-party only and cannot replay captures from Amazon Bedrock or Google Cloud Vertex AI. The developer narrows his logger to the body and that one header, then captures again.